"Trust bootstrap-delivered settings", an option in Setup for third-party (3P) deployments of Claude Desktop, became a menu in v20.10192.0 (2026-12-29). The menu had three choices: Not set, Trust, and Ask each user. Administrators who wanted users to be asked had two steps to take: pick Ask each user, and export the profile again.